**Which tab a browser action uses**

The active tab is where the `type` and `wait` actions of the Claude Messages API browser toolset operate when the input names no tab. This `type` input, for example, goes to the active tab:

```json
{ "text": "hello" }
```

Choosing a specific tab to act on takes one extra optional field, which the inputs of `scroll` and `javascript_exec` also include. That field is `tab_id`.